**I want to know whether a particular bond is overpriced or a bargain. Can the LSEG plugin in Claude help with that?**

Yes, the Bond Relative Value workflow of the LSEG plugin for Claude is built for that question, which it frames as whether the bond is rich or cheap. It works in three stages. First it prices the bond. Next it decomposes the bond's spread into G-spread, credit spread and residual. Finally it stress tests the bond across rate scenarios to reach the rich-or-cheap determination. Bond Relative Value belongs to the plugin's Fixed Income & Rates group.